`created_at` and storage time play separate roles in the sample Security posture burst rule, which alerts when one person makes many attestation changes. The count runs over every Compliance API Activity Feed activity that you stored, windowed by `created_at`, so it measures the person's pace and not your ingestion's. The alert is limited to groups that hold an activity stored since the rule's last run. Together these let a late activity join a burst whose other activities were stored earlier.